**Q: I assumed I'd have to copy each file into the chat and then copy Claude's fixes back into my editor by hand. Is that how Claude Code works?**

No, that copying isn't needed. Claude Code, the terminal-based coding assistant, has file operation tools that work on the files in your project. They cover three actions: searching files, reading them and editing them.

Suppose you want a function renamed. Claude Code can search the project for the places where the name appears, read those files to see how it's used, and edit them to make the change. File operations are one of four kinds of capability in Claude Code, alongside terminal access, web access and MCP server support.